**Can I stop users from picking the highest effort levels on one model in Claude Desktop on third-party (3P)?**

Yes. Add `maxEffort` to that model's entry in `inferenceModels`, the list of models that the picker offers. It sets the highest effort level (how much thinking Claude puts into a response) that Claude Desktop offers for the model in the Claude and Code tabs, and the **Effort** control doesn't offer anything above it.

```json
{
  "inferenceModels": [
    { "name": "claude-opus-5", "maxEffort": "high" }
  ]
}
```

The accepted values are `low`, `medium`, `high`, `xhigh` and `max`. The picker labels `xhigh` as **Extra**, but the configuration needs `xhigh`. Check your spelling: when Claude Desktop doesn't recognize the value, it caps the model at low.